**`custom_tool_use_id` versus `tool_use_id`**

`custom_tool_use_id` belongs to `user.custom_tool_result`, while `tool_use_id` belongs to `user.tool_confirmation`. Both hold the event ID of the tool call in Claude Managed Agents (beta). The first is spelled `customToolUseId` in Java, `customToolUseID` in PHP, and `CustomToolUseID` in C# and Go. Custom tools run in your system, using the name and input from `agent.custom_tool_use`, and only when the call is allowed. In this Python example, `call_tool` is your own function:

```python
result = {
    "type": "user.custom_tool_result",
    "custom_tool_use_id": event.id,
    "content": [{"type": "text", "text": call_tool(event.name, event.input)}],
}
client.beta.sessions.events.send(session.id, events=[result])
```